A developer maintains a product-description generator for an online furniture shop on Claude Sonnet 4.6 (`claude-sonnet-4-6`). The code sets `temperature` for livelier copy and never asks for reasoning. Seeing a lower price per token on Claude Sonnet 5.6 (`claude-sonnet-5-6`), she plans a one-line swap and scales her cost estimate by the price alone.

Three things need attention in her Messages API code. Claude Sonnet 5.6 has thinking always on, including in requests that don't ask for it. It returns errors for sampling parameters (`temperature`, `top_p`, and `top_k`), for thinking budgets, and for forced tool use (tool choice `any` or `tool`), so `temperature` has to be removed.

The estimate also needs a second input. Claude Sonnet 5.6 does cost less per token than Claude Sonnet 4.6, but identical text comes to about 30 percent more tokens, so token counts from the old model understate the new ones.